A portfolio manager at a regional insurer has been offered a corporate bond and wants to know whether it is attractively priced relative to the market before she commits money. A yield figure alone does not answer that.

The `/analyze-bond-rv` command addresses this question. It belongs to the LSEG Financial Analytics Plugin, a partner-built plugin in the anthropics/financial-services GitHub repository that packages LSEG's financial analytics MCP tools into higher-level workflows. The command performs relative value analysis on one or more bonds by bringing together four kinds of evidence: pricing analytics for the bond itself, yield curve context, a decomposition of the credit spread, and rate shock scenarios that show how the position reacts when rates move. She can run it on the single bond she was offered or on several candidates together.